Every time Ingrid tests her workshop demo, it creates a fresh agent, environment and session on Anthropic's side. She wants the script to tidy up after itself when it finishes.

Claude Managed Agents resources are cleaned up by archiving them, with one call per resource on the Anthropic Python SDK's beta surface. The Claude Cookbook's MongoDB Atlas notebook (June 22, 2026) waits for the session to reach idle status first, then archives the session, the environment and the agent. Its `wait_for_idle_status` helper is imported from the repo's `utilities` module rather than from the SDK, so Ingrid runs her script from a clone of that repo.

```python
from utilities import wait_for_idle_status

wait_for_idle_status(client, session.id)
client.beta.sessions.archive(session.id)
client.beta.environments.archive(env.id)
client.beta.agents.archive(agent.id)
```

Throwaway database data gets its own step: the notebook drops its demo collection with `notes.drop()`.